**Code walkthrough: the inner loop of `ConvertYUV420ToRGB`**

For real-time display of raw video from the Zoom Video SDK on Windows, the partner-built Zoom plugin in anthropics/knowledge-work-plugins provides `ConvertYUV420ToRGB(YUVRawDataI420* data, unsigned char* rgbBuffer)`. Its input is a `YUVRawDataI420` frame, whose planes come from `GetYBuffer()` for luminance and from `GetUBuffer()` and `GetVBuffer()` for chrominance. Each of these returns `char*`. The class also has `GetBufferLen()`, which gives the total buffer size as an `unsigned int`, though this function does not call it.

```cpp
char* yBuffer = data->GetYBuffer();
char* uBuffer = data->GetUBuffer();
char* vBuffer = data->GetVBuffer();

// for each pixel (x, y):
int yIndex = y * width + x;
int uvIndex = (y / 2) * (width / 2) + (x / 2);

int Y = (unsigned char)yBuffer[yIndex];
int U = (unsigned char)uBuffer[uvIndex];
int V = (unsigned char)vBuffer[uvIndex];

int C = Y - 16;
int D = U - 128;
int E = V - 128;

int R = (298 * C + 409 * E + 128) >> 8;
int G = (298 * C - 100 * D - 208 * E + 128) >> 8;
int B = (298 * C + 516 * D + 128) >> 8;
```

The first two lines of the loop compute positions. Every pixel has its own `yIndex`, whereas one `uvIndex`, built from halved coordinates and half the width, serves both the U and V planes. The next three lines read the samples, casting each `char` to `unsigned char`.

The remaining lines are the ITU-R BT.601 conversion in integer arithmetic. Red depends on C and E, blue on C and D, and green on all three. The function then clamps R, G and B to [0, 255], which matters because results can leave that range: Y = 235 with V = 240 gives R = 434, which is clamped to 255.